**Q: One of my custom tools issues refunds, and I don't want Claude firing it without a check. I'm on the TypeScript Claude Agent SDK. What controls that per tool?**

Use a `permission_policy`. In the TypeScript SDK, `createSdkMcpServer()` wraps your custom tools in an in-process MCP server and returns a config object. Add a `permission_policy` for the refund tool to that returned object. The policy can require approval for Claude's calls to the tool, or it can block those calls. This differs from adding a tool to your allowed tools, which pre-approves its calls rather than gating them.